# Worked example: publishing split metadata

A Claude Enterprise team runs an MCP server and a private OAuth authorization server behind an MCP tunnel, with routes named `docs` and `auth`. They choose split metadata, in which the published documents list one hostname for browsers and a tunnel hostname for Claude. The `auth` route already exists, and no client on their own network signs in by reading these documents. That matters because after the edits every reader gets tunnel hostnames, and a client like Claude Code on a member's computer couldn't sign in.

First they locate the authorization server's document. It publishes `/.well-known/oauth-authorization-server`, so they edit that. A server offering only `/.well-known/openid-configuration` would have that one edited, and an issuer with the path `/realms/example` would call for `/.well-known/oauth-authorization-server/realms/example`.

```json
{
  "issuer": "https://auth.abc123.tunnel.anthropic.com",
  "authorization_endpoint": "https://sso.example.corp/authorize",
  "token_endpoint": "https://auth.abc123.tunnel.anthropic.com/oauth/token",
  "registration_endpoint": "https://auth.abc123.tunnel.anthropic.com/oauth/register",
  "code_challenge_methods_supported": ["S256"]
}
```

In this excerpt, `issuer` and the token and registration endpoints move to the tunnel hostname, as would any revocation or userinfo endpoint. The `authorization_endpoint` stays where browsers can load it, and `S256` remains in `code_challenge_methods_supported`. Not shown are `jwks_uri` and any introspection endpoint, which they leave on a hostname the MCP server can reach.

Next they update the MCP server's `/.well-known/oauth-protected-resource`:

```json
{
  "resource": "https://docs.abc123.tunnel.anthropic.com/mcp",
  "authorization_servers": ["https://auth.abc123.tunnel.anthropic.com"]
}
```

The entry in `authorization_servers` repeats the new `issuer` exactly, and would include its path if it had one.